**What the Cloudinary transformations skill supports**

The transformations skill in the Cloudinary plugin for Claude builds and validates Cloudinary delivery URLs from natural language, and it supports a range of operations. These include resize and crop modes, format and quality optimization, video trimming and overlays. Effects are supported as well, with background removal and generative fill named as examples. The plugin's listing ends this list with "and more", so it is not exhaustive.